**Who on our Claude Team plan is actually allowed to buy seats? I'm an Admin and I can't find the billing page.**

That matches how permissions work on Team plans. Purchasing seats and opening Organization settings > Billing are limited to two roles, Owner and Primary Owner. As an Admin you can't buy more seats, but you can manage the ones your organization already has: Admins and above can change which seat type a member holds (Standard or Premium) from Organization settings > Members. If your team needs a larger allocation, ask an Owner or the Primary Owner to make the purchase.